Spotting emails that still await a reply and converting a daily spreadsheet into a report were among the live demonstrations planned, using entirely fictional data, for a December 18, 2026 session on connectors, which link Claude to email, calendar, files and chat. The same session was set to close the gap to real use with a one-week challenge in which each attendee applies a connector to one of their own tasks. Anthropic and its partner Andela titled it "Connectors: put Claude to work in the tools you use every day."